**A thread list, tool cards, and per-command approval in one sample**

Consider a spreadsheet tool where users switch between past threads, see each tool call as a card, and confirm shell commands first. A sample for Claude Managed Agents (beta) covers all of this. Its thread list is the set of sessions, its messages and tool cards come from one reducer applied to the session event log, and an Allow/Deny gate appears inline ahead of every bash command. The sample is the assistant-ui quickstart, a spreadsheet analyst located at `managed-agents/assistant-ui` in `anthropics/claude-quickstarts`.